**Worked example: one water bottle request, three pieces of copy**

The Claude Cookbook's orchestrator-workers tutorial, published December 19, 2024, builds a Python class named `FlexibleOrchestrator`. In this pattern a central LLM, the orchestrator, reads a task and decides at runtime which subtasks to create. Separate LLM calls, the workers, then carry out one subtask each. The tutorial's sample run started from this call:

```python
results = orchestrator.process(
    task="Write a product description for a new eco-friendly water bottle",
    context={
        "target_audience": "environmentally conscious millennials",
        "key_features": ["plastic-free", "insulated", "lifetime warranty"],
    },
)
```

That single request yielded three results. Each one matched a subtask type and description that the orchestrator had picked during the run.

**Approach 1: TECHNICAL-SPECIFICATIONS.** This worker answered with a spec sheet in Markdown, organized under headings with bullet lists beneath them. Its sections dealt with materials and construction, environmental certifications, sustainability metrics, durability, physical dimensions, compliance testing, and manufacturing and supply chain.

**Approach 2: LIFESTYLE-EMOTIONAL.** The second result contained no specification lists. It addressed the reader as "you" in flowing paragraphs, beginning with the choice a person makes every morning, and told a story about personal values and identity. It closed with the line "Welcome to the movement. Welcome home."

**Approach 3: BENEFIT-PRACTICAL.** The third worker wrote problem-solution copy. It started with familiar annoyances, among them coffee that turns lukewarm by mid-morning. A series of short paragraphs under bold headings followed, covering temperature retention, durability, convenience and money saved, with the environmental advantages worked into those practical points.

The orchestrator's analysis linked each angle to a channel: e-commerce listings and comparison shopping for the first, social media and brand-building content for the second, and broad retail contexts for the third.